**`--since=2m` in the tunnel verification command**

`--since=2m` restricts the `kubectl logs` output to the last 2 minutes, and it appears in the command that verifies a Claude Enterprise MCP tunnel on Kubernetes. The window matches the rule for the test: run the command within 2 minutes of the tool call that a member asked Claude to make through the connector. The command reads the `mcp-proxy` container, the tunnel stack's proxy, on the gateway pods in the `mcp-tunnel` namespace and keeps the `request completed` lines.

```bash
kubectl -n mcp-tunnel logs -l app.kubernetes.io/component=gateway \
  -c mcp-proxy --prefix --tail=-1 --since=2m | grep "request completed"
```